A junior analyst at a brokerage has finished the body of her first report on a newly covered company and has a pile of leftover tables: a longer set of projections, detailed assumptions, and a few supporting schedules that crowded the main text. She wonders where they belong.

The initiating-coverage skill, part of the equity-research plugin in Anthropic's anthropics/financial-services repository, places them in the appendices. During Phase E of Task 5 (Report Assembly), Claude is told to use the DOCX skill to build pages 41-50 under two level-1 headings. "Data Sources & References" lists all the sources used throughout the report. "Additional Tables" holds extended financial projections, detailed assumptions tables, and any supporting tables that didn't fit in the main sections.